**Does asking Claude for verifiable sources use many more tokens?**

Verifiable sources come at a small token cost on the Claude API. The extra usage falls on input: system prompt additions and document chunking raise input tokens slightly. Output is where the feature is economical, being very efficient with output tokens. A developer comparing the same question with and without sourcing should expect the sourced version to show a somewhat larger input count. The setting responsible is `citations.enabled=true` on the request's documents, which turns on citations.